A backend developer named Tomás is writing a small helper that fetches attachments from Claude chats. He is unsure what identifies a file in the request and has been about to try the file's name, `budget.xlsx`.

For the Claude Compliance API endpoint `GET /v1/compliance/apps/chats/files/{claude_file_id}/content`, which downloads the binary content of a file referenced in chat messages, the identifier is the file ID. The endpoint has a single path parameter, `claude_file_id`. It is a string that holds the file's tagged ID, such as `claude_file_abc123`.

Tomás therefore builds the path from that ID. For the sample ID, the request looks like this:

```bash
curl https://api.anthropic.com/v1/compliance/apps/chats/files/claude_file_abc123/content \
    -H 'anthropic-version: 2026-10-21' \
    -H "Authorization: Bearer $ANTHROPIC_COMPLIANCE_API_KEY"
```